Is there an exit for an organization on Claude Enterprise that has started protecting data with its own key? Within that organization there isn't: it can neither adopt a different key nor go back to having none. The workaround that Claude Platform offers, creating a new workspace and moving traffic to it, is specific to Claude Platform, where keys attach to workspaces. On Claude Enterprise, a customer-managed encryption key (CMEK) is added to the organization itself.